**Which organizations meet an Anthropic policy's definition**

When Anthropic determines which organizations meet the definition set out in one of its policies, those organizations make up an eligibility list. The Claude API exposes such a list one version at a time, through the beta route `GET /v1/user_profiles/eligibility_lists/{eligibility_list_id}`, which is open solely to platforms that Anthropic has approved for it. The object type that stands for one of these versions is `BetaEligibilityList`.